Plugins added in Claude for Government from a marketplace archive (one upload that packages several plugins) are not installed on members' Claude Desktop automatically at first. They are offered, and each member has to install them from the organization's plugins. The reason is the install behavior that these plugins begin with, which is **Members choose** rather than **Auto-install**. That starting value can be changed on each plugin's row on the **Plugins** card by selecting the other behavior and saving the change.